**Q: My React component re-renders a lot. Where should the embedded Zoom client live, and how do I type it in TypeScript?**

Keep it in a ref and create it once. The basic React pattern in the partner-built Zoom plugin's Component View skill (anthropics/knowledge-work-plugins) imports `ZoomMtgEmbedded` from '@zoom/meetingsdk/embedded' and types the client as `ReturnType<typeof ZoomMtgEmbedded.createClient>`. A `useRef` holds the client, and a `useEffect` with an empty dependency array creates it. A second ref points to the container div, which the example sizes at 100% width and 500px height.

```tsx
import ZoomMtgEmbedded from '@zoom/meetingsdk/embedded';

type ZoomClient = ReturnType<typeof ZoomMtgEmbedded.createClient>;

// inside the component
const clientRef = useRef<ZoomClient | null>(null);
const containerRef = useRef<HTMLDivElement>(null);

useEffect(() => {
  if (!clientRef.current) {
    clientRef.current = ZoomMtgEmbedded.createClient();
  }
}, []);

// in the returned JSX
<div ref={containerRef} style={{ width: '100%', height: '500px' }} />
```